**Local MCP servers not starting in VS Code, scripts, or SDK apps**

A local stdio MCP server that fails to launch inside VS Code, a `claude -p` script, or an Agent SDK app may be held back by an organization setting. When the session runs on the developer's sign-in to the organization, Claude Code honors the Enterprise Admin Console's **Allow local MCP servers** switch in all three places. An administrator sets it on the **Connectors** page under **Organization settings > Desktop 3P**, and it needs Claude Code 2.1.335 or newer.